**Workspaces** is the setting that defines which workspaces' spans an OpenTelemetry destination receives from the Claude API. **All** covers every workspace in the organization, including the Default Workspace and those created later. **Selected** covers only the ones you pick. **All except** behaves like **All** but leaves out the ones you pick. Spans go to every enabled destination that covers the workspace where the request or session runs.